A data engineer at a publishing house made her export job reject every download that arrives without a checksum. Now the job throws away a share of its downloads, including every archive of a multi-file Artifact.

Her rule is too strict for the Compliance API's Download Code Artifact Content endpoint, `GET /v1/compliance/apps/code/artifacts/{artifact_id}/content`. Its checksum header, `Content-MD5` (base64), depends on what is returned:

- The ZIP of a Claude Doc (`claude_docs`) or a Claude Sheet (`claude_sheets`) always has it.
- A single file has it only when the file is stored uncompressed.
- A ZIP archive of a version's files never has it.

She should check the body against `Content-MD5` whenever the header is present and not treat its absence as an error in the other cases. Because the value is base64, her computed digest needs the same encoding before the comparison.